**Zoom API code 403 for missing shared access**

Code 403 with the message below is the error that the Zoom API returns when shared access has not been granted. Shared access permissions are what a user must authorize before an app installed by someone else accesses that user's resources.

```json
{
  "code": 403,
  "message": "authenticated user has not permitted access to the targeted resource"
}
```

The partner-built Zoom plugin's API Architecture guide gives the resolution: direct the user to enable shared access permissions in their Zoom settings.